**Work that was once out of reach for a bank's engineers**

A day a week was about what one South African bank's engineers used to try to give to product development, with audits, support and uptime taking seventy percent of their time. With Claude, the team now investigates faults it would once have left alone. The executive who gave those earlier figures, Group CIO Andrew Baker of Capitec, described the difference in Anthropic's customer story on the bank with the words “The stuff that we get to now, we couldn’t have dreamt of getting to.”